**Q: Connected tools turn up nothing. Then what does `/customer-research` do?**

When no connected sources yield results, the customer-research skill in Anthropic's customer-support plugin tells Claude to perform web research on the topic and to ask you for internal context. Its example wording for the first request is: "I couldn't find this in connected sources. Do you have internal docs or knowledge base articles about this?" Claude may also ask whether your team has discussed the topic before and which chat channels it should check. A third prompt looks for a person: "Is there a subject matter expert who would know the answer?"